**Checking that a deployed Modal demo works**

Output from a test of the `anthropics/claude-quickstarts` Modal demo appears in two places. `modal app logs self-hosted-sandboxes` shows the webhook's activity, while the Sandbox's `[runner]` output is in the Modal dashboard at Apps -> self-hosted-sandboxes -> Sandboxes. The test itself is an `ant beta:sessions create` call with `--agent`, `--environment-id` and `--initial-event`. Each ID it needs is looked up by the path of the file declaring that resource. This command, for instance, returns the `env_...` ID:

```sh
jq -r '.resources["./environments/webhook-demo.yaml"].id' claude-lock.json
```

`ant apply` writes that lockfile, `claude-lock.json`.